**Plugins in the Claude Agent SDK**

Plugins are bundles of custom functionality that extend Claude Code and can be shared across projects. The Claude Agent SDK, available in TypeScript and Python, can load them programmatically: an application points the SDK at the local directories that hold its plugins, and the capabilities inside become part of the agent session. The loading happens in code, through the options passed to `query()`.